"Every row says the model is null," Jonas tells his team lead after his first call for token usage. Nothing is broken. In the legacy Claude Enterprise endpoint `GET /v1/organizations/analytics/usage_report`, which needs a `read:analytics` API key, a dimension field is filled in only when that dimension is listed in `group_by[]`. Otherwise it is null.

The rule covers `claude_tag_category`, `claude_tag_user_id`, `context_window`, `inference_geo`, `model`, `product`, `rbac_group_id`, `slack_channel_id` and `speed` (`fast` or `standard`). To see model and speed values, Jonas groups by both:

```bash
curl -G https://api.anthropic.com/v1/organizations/analytics/usage_report \
    -H "Authorization: Bearer $ANTHROPIC_API_KEY" \
    -d 'starting_at=2026-09-01T00:00:00Z' \
    -d 'group_by[]=model' \
    -d 'group_by[]=speed'
```

If this becomes a new integration, it should use `GET /v1/organizations/analytics/usage` in the Usage and Cost Analytics API.